**Visible tool call, invisible app: what to check first**

Of all the problems developers meet when building MCP Apps for Claude, the most common is a tool call that appears normally with nothing showing underneath it. An MCP App is meant to render there, in an iframe attached to the Model Context Protocol tool call. Two questions usually find the cause. Does the iframe have any height, or is it zero? And did the app establish its connection, which in vanilla JS means calling `app.connect()`?